Cove, a visual workspace built on Claude models, is used for both personal and work projects, according to co-founder Stephen Chau. "People come to Cove to collaborate with AI on a variety of personal and work projects," he said. His examples included planning kids' birthday parties, building exercise and meal plans, working on business plans, finding sales prospects and designing home renovations.